A technical writer wants to talk through documentation edits with Claude Code on her MacBook. Her terminal was missing from the macOS Microphone settings, so she ran `tccutil reset Microphone com.apple.Terminal`, closed the Terminal window, opened a new one, and ran `/voice`. No permission prompt appeared, and she assumes the reset failed.

The missing step is a full quit. macOS won't re-prompt a process that is already running, and closing a terminal's windows is not the same as quitting the app. After resetting the microphone permission for Claude Code voice dictation, the speech-to-prompt feature that `/voice` enables, she has to quit the terminal app with Cmd+Q and open it again. In the relaunched Terminal she starts Claude Code and runs `/voice`. macOS now prompts for microphone access, and she allows it.